**Q: Claude Code says `hooks path not found:` and then a path for my plugin. I've gone over my hooks JSON three times and the syntax is fine. What am I missing?**

The syntax isn't what this error is about. `hooks path not found: <path>` means that no file exists at the `<path>` shown in the message. The alternative wording, `Path not found: <path> (hooks)`, means the same thing. Either one can appear in the `/plugin` **Errors** tab or in `claude plugin list` output.

Compare the path in the message with what's actually on disk. If the path is wrong, correct it so that it points to your hooks file. If the path is right and the file is missing, add the file at that location.